Every time a new question comes up about a Claude model, the lead developer of a podcast transcription tool runs a web search and bookmarks whatever Anthropic document turns up. The bookmarks folder has become a mess, and some models have no entry at all.

One page replaces that folder. The Model cards page of the Claude Platform documentation, at https://platform.claude.com/docs/en/resources/overview, gathers the system cards and model cards for Claude models. These are the documents in which Anthropic gives detailed documentation of a model or a group of models. The list reaches from the Claude 2 Model Card to the Claude Opus 5.6 and Sonnet 5.6 System Card. The developer can bookmark that single address and follow the link for whichever model the transcription tool calls.